The commerce-evals skill in the commerce-builder Claude Code plugin (anthropics/commerce-agents) defines an eval case for a shopping or merchant agent as a JSON object. The skill is the one home of the case shape and the scorer names, and the `/author-commerce-evals` command refers to it. The top-level fields are shown here, with `state` and `expected` shortened:

```json
{
  "id": "<flow>-<nnn>-<behavior>",
  "priority": "critical | high | medium | low",
  "difficulty": "easy | medium | hard",
  "tags": ["..."],
  "skip": "<reason, when a case cannot run yet>",
  "state": {"seen_products": ["..."]},
  "turns": ["<the customer's or operator's message>", "..."],
  "expected": {"calls_tool": ["..."]},
  "notes": "<what the case pins and the fixture fact that decides it>"
}
```